Jonas likes a lean Debian system and habitually adds `--no-install-recommends` to every apt command. He installed the Claude desktop app for Linux (beta) that way. Now, when he tries to start a long task, he sees "Cowork requires QEMU".

Cowork, the part of the app for longer agentic work, runs its tasks on Linux in a virtual machine, which needs QEMU and UEFI firmware packages. These are recommended packages of `claude-desktop`, so an ordinary `apt install claude-desktop` installs them by default. They end up missing in two cases: an install with `--no-install-recommends`, as Jonas did, or a minimal system image that skips recommended packages.

In both cases Cowork shows the `apt install` command to run along with the message. Jonas runs that command and then restarts the app, because it checks these requirements only once at launch.